**Isolating the cost of a pilot feature**

*We're launching a customer chatbot as a trial, and leadership will ask what it alone costs on Claude Platform. Do we need a second organization?*

A second organization isn't necessary. Create a workspace for the chatbot inside your existing one; workspaces made for specific projects or products let you track their usage and costs separately, while billing and administration remain centralized. Pick a name that states what the workspace is for, such as "Production - Customer Chatbot". An internal project under development might be called "Dev - Internal Tools" in the same style. The Usage and Cost Analytics API then reports usage and costs by workspace, which gives you the chatbot's numbers.